Tomás, a junior associate, supports three senior advisors. On a single Tuesday he has to get one of them ready for a client review, check a proposed change to a portfolio's allocation, and write up next steps after an afternoon call. He wants to know which of these jobs Claude has ready-made help for.

Each of them matches a skill in Claude for Financial Advisors, a plugin that bundles advisor skills with new connectors to portfolio platforms, CRMs and planning tools. Its skills cover five areas: meeting prep, portfolio rebalance reviews, estate and tax briefs, post-meeting follow-up, and compliance review. For Tomás, the morning review falls under meeting prep, the allocation check under portfolio rebalance reviews, and the write-up under post-meeting follow-up. The remaining two areas, estate and tax briefs and compliance review, round out the set.